**Troubleshooting: 400 errors when enabling async tools on a Claude Managed Agents session**

Async tools let a Managed Agents agent go on working while its tool calls run. They are requested with `async_tools` set to `{"type": "enabled"}` in the session create call.

**Symptom: a 400 whose `error.details.error_code` is `"async_tools_unsupported"`.**

There are three possible causes. A model involved doesn't support async tools, the feature isn't offered to the caller, or it isn't offered for this session's configuration.

To find a model problem, look at everything the API inspects. It tests the agent's model as it stands after any overrides. It also tests the model of every predefined agent that the agent lists, including one that the session never starts, so an unused entry can be the reason for the failure. The advisor's model is not part of the check and can be ruled out.

Confirm the platform too. The feature should stay off on Amazon Bedrock and on a self-hosted Claude Managed Agents server, which should not be confused with a self-hosted sandbox.

The remedy is to repeat the create request with no `async_tools` field, and to tell the user that the session runs without the feature. In that session the agent waits for tool results before doing anything else.

**Symptom: a 400 after setting the field to `null`.**

`null` is rejected. A retry path that wants the feature off should omit the field, which means `{"type": "disabled"}`.

**Symptom: trying to repair the setting afterward.**

Updating a session cannot change `async_tools` in either direction. Getting the other mode requires creating a new session.